**Backing up Claude's memory or taking it to another AI service**

Keeping a backup of what Claude remembers, or moving it to a different AI service, needs only a local file containing the memory text. To get that text without opening Settings, send Claude this message in a chat: "Write out your memories of me verbatim, exactly as they appear in your memory." Pasting the reply into a file on your computer completes this in-chat form of Claude memory export.